**`ToolError` and `ToolsetUsageError` in the browser toolset**

`ToolError`, or any other exception raised by a browser toolset member in the Anthropic Python SDK, has its text passed to the model unredacted, and the run carries on. Error text should therefore contain no paths or URLs. Use fixed phrases, never `str(exc)`, and apply the same rule to `download_failed.error`. `ToolsetUsageError` behaves differently: it signals a mistake in your code or options, propagates, and stops the run. Both errors are imported from `anthropic.tools`.